**Always writing, never reading: what did I misplace?**

*My Claude request is fixed instructions, then search results fetched for that user, then the question. I put `cache_control` on the search results block.*

Move it up one block. A breakpoint, the block carrying `cache_control`, is the only point where Claude prompt caching writes an entry, and the entry is identified by a hash of the prefix up to and including that block. Your search results are per-request context, so the hash differs on each call and never matches an earlier entry.

Timestamps and the incoming message cause the same failure. Put the breakpoint on the last block that is identical in every request. For you, that is the end of the fixed instructions, with the search results and the question following after it.